**Q: So I was looking at a memory I manage through `anthropic_beta_memory` in Anthropic's Terraform provider, and `content` came back as `null`. I only wanted to know whether the text had changed. Why is it null, and can I check without pulling the whole document?**

`content` is `null` when the response uses `view=basic`, a view that leaves out the memory's text. Two read-only attributes are always set regardless of `view`: `content_size_bytes`, the size of the content in UTF-8 bytes, and `content_sha256`, the content's SHA-256 digest.

Because both values are present even in a basic response, you can detect a change without fetching the content. Compare the digest and size against values you recorded earlier, and a difference tells you the memory's text has changed.